The **Discover** tab is the part of Claude Code's `/plugin` panel that lists the plugins from your marketplaces, which are the plugin catalogs you have in Claude Code. It can be searched, and it is one way to see what the official `claude-plugins-official` marketplace contains. To reach it, run this command in an interactive session:

```
/plugin
```